**Liveness probes and alerts need different signals from a runner**

A liveness probe for a Claude Code self-hosted runner, the process that executes cloud sessions in a self-hosted environment (Team and Enterprise public beta), belongs on the HTTP status code of `/healthz`. Poll staleness is a signal for alerting instead, because the time since the last successful poll climbs while Anthropic is unreachable from the runner, even though the process is alive. The body field that holds this age is `last_poll_age_ms`.